The `beta:` prefix in the Anthropic CLI (`ant`) is where the Claude API's beta resources live: agents, sessions, environments, deployments, vaults and memory stores. A command under this prefix automatically sends the right `anthropic-beta` header.

```sh
ant beta:agents retrieve --agent-id agent_01...
```

This call needs no header argument. Pass a beta header yourself only when you want to override the CLI's choice, which is done with `--beta <header>`.